Three things are waiting to be sent in a brewery's batch-planning assistant: two finished lookups of hop stock, the brewer's late remark "we're out of the Belgian yeast," and the app's own nudge asking for a status line. The developer needs an order that Claude Sonnet 5.5 will read correctly, since the model sometimes mistakes mid-task user input for instructions injected through tool results.

The safe arrangement uses two messages:

```text
user message:
  tool_result   (first stock lookup)
  tool_result   (second stock lookup)
  text          "we're out of the Belgian yeast"
mid-conversation system message:
  the app's reminder
```

The `tool_result` blocks lead, and the brewer's words follow the last of them as a text block. Notices from the harness, meaning the code that runs the tool loop, come afterward in a separate system message. A notice and the user's words never share a block.